**Q: My alert rule fires whenever `hostname` shows up in a `ghe_configuration_updated` event, since only changed fields get recorded. Did someone really repoint our GitHub Enterprise connection at another host?**

No, and the rule needs fixing. In the Compliance API's `ghe_configuration_updated` activity, returned by `GET /v1/compliance/activities` when an admin updates a GitHub Enterprise (GHE) configuration, `hostname` is the hostname of the GitHub Enterprise instance. It is immutable and is included purely for context, so its presence doesn't indicate a change. The "only when changed" behavior applies to the previous/new pairs, such as `port` and `previous_port` or `display_name` and `previous_display_name`. There is no previous-value counterpart for `hostname`. Base the alert on those pairs or on flags like `webhook_secret_updated`.